`io.modelcontextprotocol/protocolVersion` and `io.modelcontextprotocol/clientCapabilities` are the two required fields in the `_meta` (metadata) object of every client request under the Model Context Protocol (MCP) 2026-07-28. The first is a string such as `"2026-07-28"`, and the second has type `ClientCapabilities`. Servers read them to identify the version and capabilities in use without relying on prior connection state. A request that lacks either is malformed: the server MUST reject it with JSON-RPC error `-32602` (Invalid params) and, on HTTP, status `400 Bad Request`.

```json
"_meta": {
  "io.modelcontextprotocol/protocolVersion": "2026-07-28",
  "io.modelcontextprotocol/clientCapabilities": {}
}
```